List endpoints in Anthropic's Compliance API return pages of records without two things that some clients look for: a `total_count` field and a checksum. A client therefore has no server-supplied total to compare with the number of records it stored, and no server-supplied hash to verify against. Completeness has to be attested by the integration itself, through a log that it writes for each export run, covering the cursors, record count, run timestamp and final `request-id`.